A regulatory monitor surfaces signal instead of noise once it knows what to watch, which policies the team has, and how material a change must be to matter. In Claude Cowork's Regulatory Legal plugin, one interview supplies all three by building a watchlist, indexing the policy library and learning the materiality threshold. The skill that conducts it is /cold-start-interview.